The `/run` endpoint of a scheduled deployment in Claude Managed Agents creates a session immediately instead of waiting for the cron schedule. It works while the deployment is paused as well, and its intended use is testing a deployment before committing to the schedule. The deployment run record it writes has `trigger_context.type: "manual"`. In the SDK the call is `client.beta.deployments.run(id)`; raw requests need the beta header shown here.

```bash
curl -fsSL -X POST "https://api.anthropic.com/v1/deployments/$DEPLOYMENT_ID/run" \
  -H "x-api-key: $ANTHROPIC_API_KEY" \
  -H "anthropic-version: 2026-10-21" \
  -H "anthropic-beta: managed-agents-2026-04-01"
```